**Code review: results handling in an eval runner for a Claude API app**

*Context: this runner will be used for hill-climbing, the loop of changing the app, re-running a fixed eval and keeping what moves the score. The change under review calls the model for each case, grades the output, retries failures, calls the model again to save a transcript, and writes out one average score.*

**Blocking: only the average is persisted.** Hill-climbing needs a record for every case. Please save the full transcript, `model`, `usage` with its input, output and cache token counts, and the grade dict returned by the grader.

**Blocking: the transcript comes from a second call.** The saved transcript is a different sample from the one that was graded, so a reader investigating a failure would be studying output that never earned that grade. Keep the transcript from the same model call that produces the score.

**Blocking: a pass on retry is recorded as a pass.** The default is strict scoring per attempt. A case that failed first and passed only when retried counts as a fail, unless the app's owner decides otherwise. I see no such decision here.

**Blocking: retries vanish from cost.** The final attempt overwrites the earlier usage, so the extra calls are absorbed without trace. Retry attempts need to appear in cost accounting. Please also state which attempt's grade, transcript and usage land in the results.

**Question:** did you search the repository for an existing runner or wrapper that already persists these fields? That search should come before building a new one.